**Q: Someone in my lab mentioned Claude Science. What is it?**

Claude Science is an app from Anthropic, which describes it as "an AI workbench for scientists." Anthropic lists three characteristics: the app integrates the tools researchers commonly use, it produces auditable artifacts, and it provides flexible access to computing resources. In terms of what it does during a project, the Claude Science app runs analyses, searches databases, and traces every step from data wrangling to publication. Anthropic lists it among its products and programs that support higher education.